**Checking the issuer before redeeming an MCP authorization code**

Before a Model Context Protocol (MCP) client redeems an authorization code, it MUST check any issuer value in the authorization response against the issuer it recorded. A response that omits the value MUST be rejected when the authorization server has advertised support for it. Metadata gets a similar check: if its `issuer` does not match the identifier used for the lookup, the client MUST NOT use it. SEP-2468 added these rules in the 2026-07-28 specification revision. The value in question is the RFC 9207 `iss` parameter, which authorization servers SHOULD send.